To keep your API key and tokens out of the environment that Claude's shell commands inherit, remove them at the moment the shell is launched. Anthropic's Python example for the Claude API bash tool does this with `/usr/bin/env`, which receives `-u <KEY>` for each of three variables before starting bash. The argument list handed to `subprocess.Popen` expands to:

```python
[
    "/usr/bin/env",
    "-u", "ANTHROPIC_API_KEY",
    "-u", "ANTHROPIC_AUTH_TOKEN",
    "-u", "ANTHROPIC_IDENTITY_TOKEN",
    "/bin/bash",
]
```